**Why two Console numbers disagree right after a billed request**

Minutes after a customer-billed Claude API request, one figure in the Claude Console may have moved while the others haven't. Each refreshes at its own pace in Linked billing, a beta feature of Claude Platform OAuth. Slowest on the customer's side is your app's monthly cost and usage, updated every few hours. Your own User profiles page refreshes roughly hourly, though a given request may need a few hours to show. The fast one, at about a minute, is spend against the cap on the customer's Linked platforms page.